**Microsoft sign-in domain list changed. Is it logged, and in what shape?**

Yes. It shows up in the Compliance API feed at `GET /v1/compliance/activities` as part of a `parent_organization_settings_updated` activity. The relevant entry in the `updates` array has type `microsoft_login_domains`, and it records a change to the list of the parent organization's verified email domains for which Microsoft sign-in is enabled. You get lists rather than a single domain: `previous_value` holds the domains immediately before the change and `current_value` holds them immediately after. Each is an optional array of strings. Comparing the two arrays reveals which domains were added or removed.

```json
{
  "type": "microsoft_login_domains",
  "previous_value": ["example.com"],
  "current_value": ["example.com", "example.org"]
}
```